**Computer use toolset, MCP servers, and other tool steps for Claude Sonnet 5.6**

The computer use toolset is what Messages API code moves to if it uses an earlier version of the computer use tool and is migrating to Claude Sonnet 5.6. That step applies to all starting models, as does renaming any MCP server that the API rejects. Claude Sonnet 4 adds two steps of its own: update the text editor and code execution tools, and handle the context window stop reason.